Hiroshi manages a four-person product design studio and keeps a simple list of the software his team uses, with a link to the terms for each item. One designer wants to let Claude create and edit geometry in Autodesk Fusion, and Hiroshi needs to know whose terms to record.

The Autodesk Fusion listing in the Claude marketplace answers this directly: use of the connector is subject to the Autodesk Terms of Use. The connector is the Fusion MCP server, which links Claude to a live Autodesk Fusion session for real-time modeling and command-based operations.

The terms are published by Autodesk at https://www.autodesk.com/company/terms-of-use/en/general-terms. Hiroshi adds that address to his list beside the entry for the Autodesk Fusion connector and reads the terms before the designer selects "Add to Claude."